**Reference card: Claude Code slash commands added or changed, June 2 to July 7, 2025**

A slash command is typed into Claude Code's prompt with a leading `/`. The entries run in release order.

**`/permissions`** became the new name of `/allowed-tools` in version 1.0.7 (June 2, 2025). That release also migrated `allowedTools` and `ignorePatterns` out of `.claude.json` into `settings.json`, and it deprecated the `claude config` commands in favor of editing `settings.json`.

**`/upgrade`** appeared in 1.0.11 (June 4, 2025) to make switching to Claude Max plans smoother. Claude Pro subscribers gained the use of Claude Code in the same version.

**`/mcp`** concerns servers connected through MCP, the open standard for tool and resource servers. Version 1.0.18 (June 9, 2025) added a detailed display of server tools there, alongside auto-reconnection for MCP SSE connections on disconnect. Version 1.0.44 (July 7, 2025) put tool annotations and tool titles in the view and added support for `resource_link` tool results.

**`/resume`** arrived in 1.0.27 (June 18, 2025) as the way to switch conversations within Claude Code.

**Custom slash commands**, the ones users define themselves, gained three abilities in 1.0.30 (June 24, 2025): running bash output, @-mentioning files, and enabling thinking with thinking keywords.

**`/export`** was new in 1.0.44 (July 7, 2025) and let a user quickly export a conversation for sharing.

Two of these commands act on conversations and serve different needs. Someone changing to another conversation wants `/resume`, and someone handing a conversation to a teammate wants `/export`.